The plugin-structure skill, which belongs to the plugin-dev plugin in Anthropic's claude-plugins-official repository, makes four recommendations for conflicts between Claude Code plugins. Components should have unique, descriptive names. Commands can be namespaced with the plugin's name if needed. Potential conflicts should be documented in the plugin's README. The skill also suggests considering command prefixes for related functionality.